How does an agent actually reach the things it has saved? A backend developer at a regional weather service asks this before giving a forecasting agent the ability to keep notes between runs. He expects to have to teach it a separate mechanism.

In Claude Managed Agents, memory mounts directly onto a filesystem. Memories are files, so Claude can work with them through bash, a command-line shell, and through code execution. These are the same capabilities that Anthropic says make Claude effective at agentic tasks. The design follows from a finding the company reported: agents are most effective with memory when it builds on the tools they already use. For the developer, this means his agent would rely on its existing bash and code execution tools for memory. Anthropic released this memory feature in public beta.